The launch-your-agent skill for Claude Code follows a "Don't undersell" rule when it helps founders build on Claude Managed Agents. It keeps hard limits, such as sub-second latency and live phone calls, separate from its own defaults. Building a UI on top of the agent is fine. Gated write-actions, meaning those behind an `always_ask` gate or run as paper or sandbox variants, are possible even in v0 (the first version) if the founder wants them. Drafts-first is the skill's recommendation, not a "never".